"There are still matches, so did the upgrade fail?" A developer of a gardening-calendar app has moved to the `anthropic` Python SDK 1.x, repeated the text searches for old 0.x patterns, and found three lines left.

Repeating those searches over the upgraded code is a required part of verification, but a match may stay if it has a reason. Her three each have one:

- `import httpx` in a module that downloads frost dates has nothing to do with the SDK, whose HTTP layer moved to `httpx2`.
- A name beginning with `Raw` is an accepted kind of leftover.
- `output_format=` given a model class on a helper method remains valid:

```python
client.beta.messages.parse(..., output_format=Order)
```

Each reason goes into the upgrade report. A match that nobody can explain is unfinished work. For example, a schema dictionary passed as `output_format` to `client.beta.messages.create` has to move to `output_config={"format": ...}`.